The `type` inside `thinking` switches thinking off with a value that differs by model on Claude Platform. Claude Opus 5 and Claude Haiku 5.5 take this one:

```json
"thinking": {"type": "disabled"}
```

Claude Sonnet 5.5 takes another:

```json
"thinking": {"type": "between_tools"}
```

All three models add the same condition, that effort be `high` or lower. Pairing `xhigh` or `max` effort with thinking off on any of them returns a 400 `invalid_request_error`.